**Troubleshooting: Claude's Translations Are Uneven Across Languages**

**Symptom.** You asked Anthropic's Claude to help draft an email in English and were pleased with the draft. You then asked for translations into several languages, and some came out better than others.

**Cause.** Drafting in English and translating are different tasks with different expectations. Writing across formats and styles is one of Claude's uses, covering a text message, an email, a screenplay or a novel, and English is the language in which Claude is strongest because of its training data. Translation comes with a qualification: Claude knows over a dozen languages and can translate among them, but the degree of success is not the same in every case. Uneven results across a set of target languages are consistent with that.

**What to check.**

1. List the languages involved. Portuguese, French and German are some of the languages other than English that Claude is especially good at.
2. Do not conclude that a language outside those three is unknown to Claude. Portuguese, French and German are examples of particular strength, and the number of languages Claude knows is more than twelve.
3. Avoid using one translation to judge the others. Because success varies, a good French version of the email does not show that a version in another language is equally good.

**Example.** For an email going to offices in Lisbon, Paris and Berlin, the English draft uses Claude's best language, and the Portuguese, French and German translations each fall in a language it handles especially well.